A screenplay feedback service in Rust assembles each request from a varying mix of pieces: the script, earlier notes and the writer's follow-ups. Code that picks which piece to flag for reuse has become fiddly, and nobody can say whether it works.

Prompt caching in the Claude API can be set on the request as a whole. In the Rust SDK (the `anthropic` crate, in beta), `params.cache_control(CacheControl::ephemeral())` caches up to the last cacheable block, with no individual block marked. The response's usage data then shows how much was read from the cache:

```rust
use anthropic::types::messages::CacheControl;

let params = params.cache_control(CacheControl::ephemeral());
let message = client.messages().create(params).await?;
println!("Read from cache: {:?}", message.usage.cache_read_input_tokens);
```

Logging `cache_read_input_tokens` on follow-up requests gives the team a number to check.